**Q: How do I roll out a plugin to Claude Tag across all of Slack? Can I narrow it later?**

Go to **Organization settings > Claude Tag** and, under **Claude's access**, open the **Skills and plugins** tab. Click **Add**, choose the plugin you want, and click **Add** again to finish. The same steps work for an individual skill. A plugin is a packaged set of skills, which are reusable instructions for a tool or process, and adding one this way applies it to all of Slack.

You can narrow it afterward. From the **Skills and plugins** tab, open the page for that plugin or skill and use **Assign access** to limit it. Additions and removals apply to new threads only.